**We never used Offline access. How bad is an early workspace archive?**

*Hey folks, our Linked billing customers have no refresh tokens. Somebody archived the old default workspace before the move finished. I assume they're all disconnected?*

They aren't. In Linked billing (beta), archiving the app's earlier default workspace too soon makes the access token of a customer without a refresh token stop working within a few minutes, but that customer stays linked after you choose a new default workspace.

Choose the new workspace, then have each of them approve again: send them through the same approval as their first link, with their existing user profile and without unlinking first. Recovery differs for any customer who did have a refresh token. Stop refreshing those customers at once, and link them again once the new workspace is chosen.